**Too many pieces to keep together for one task**

Tomás runs a small logistics firm and has a developer on contract. For their weekly shipping report, they keep a long how-to note, a couple of scripts and a template file in different folders, and someone pastes the right bits into Claude each time.

Claude Skills are built for this arrangement. A Skill is an organized package of instructions, executable code and resources that gives Claude specialized capabilities for a specific task. The how-to note becomes the instructions, the scripts become the executable code, and the template becomes a resource, all inside one Skill.

A useful way to picture a Skill is as an "expertise package" that Claude can discover and load dynamically, so Claude brings it in when it is relevant to the request. Skills require the code execution tool to be enabled.